**My error handler switches on `error.details.error_code`, since I figured every 400 from activating customer-owned storage carries one. Today it fell through with no code at all. Is that a bug?**

No, that response is expected. In Enterprise Frontier Safeguards (beta), the Admin API request that activates an External Storage (Anthropic's record of your bucket) returns a 400 error with no `error.details.error_code` when Anthropic refuses your Google Cloud Storage bucket's region, project number, or bucket name. The error's `message` tells you what to do, so have your handler show it.

A failed setup check looks different: that 400 has `error.details.error_code` set to `storage_verification_failed`. Your handler should cover both shapes.